**Q: I'm designing a schema for parsing event flyers with the Claude API. My prompt says to skip the venue if none is printed. Anything I should do in the schema to match?**

Yes, allow `null` for that field. With structured outputs, every reply the prompt permits needs a place in the schema, and a plain required string leaves no room for a flyer without a venue.

```json
{
  "type": "object",
  "properties": {
    "title": {"type": "string"},
    "venue": {"type": ["string", "null"]}
  },
  "required": ["title", "venue"],
  "additionalProperties": false
}
```

Do the same for each value the prompt lets go missing. Avoid OpenAPI's `nullable`, which returns a 400 on Claude Opus 5.6 and Claude Sonnet 5.6. Next to `enum`, `const` or `allOf`, use `anyOf` with `{"type": "null"}`.